**`invalid_request_error` from billable code execution**

One cause of an uncoded `400 invalid_request_error` in Claude Platform linked billing (beta) is a request that both bills a customer and uses billable code execution features. The remedy is to authenticate as your app's operator service account and bill the request to your own organization. That remedy is closed to an organization that Anthropic has limited to billing customers, because such an organization can't pay for requests itself.